The editor of a math club newsletter wants solutions to all six problems from a competition in a single document, and his first thought is to paste them into one long conversation. The math-olympiad skill, in Anthropic's anthropics/claude-plugins-official repository, rules out solving them all in one agent's context, because each problem needs its own thinking budget and its own fresh-context verifier. It launches one solver workflow per problem, in parallel, using the same verbatim prompt with a different statement. When all return, adversarial verification runs per problem. The composition is mechanical: collect the outputs, fill in LaTeX sections, and compile once into a single PDF. Problems that pass get their proof in the PDF, and problems that abstain get "No confident solution" with partial notes.